**Handover letter to the new owner of our coding agent's prompt**

You are inheriting the executor system prompt, so here is why it looks the way it does. Our agent calls the Claude Messages API with the advisor tool, currently in beta (type `advisor_20260301`). The executor model does the coding, and `claude-opus-5-6` serves as the advisor it consults for strategy.

Please leave the top two blocks where they are. They come from Anthropic's suggested prompt for coding tasks: timing guidance first, guidance on treating the advice directly below it. Both must precede any other sentence about the advisor. They target steady timing and about two to three calls per task.

The economics rest on two moments. On coding and agent work, the advisor delivers higher intelligence at similar cost when it shrinks the number of tool calls and the length of the conversation. One moment is an early call, once a few exploratory reads have landed in the transcript. The other, for difficult tasks, is a closing call after file writes and test outputs are there. Before that closing call the executor is told to write the file, save the result or commit the change. Consultation takes time, and if the session ends during it, only durable work persists.

The timing block also explains that `advisor()` accepts no parameters, because the task, tool calls and results are forwarded automatically. It adds two mid-task triggers: being stuck (recurring errors, a non-converging approach, ill-fitting results) and considering a different approach.

The sentence after those blocks is ours. It sends the executor to the advisor before our todo list tool, so the advisor's plan feeds the list. If you add another planner-like tool, extend that sentence to name it.